An amateur-astronomy club built an agent that opens each night's observation log, extracts comet sightings and moves on. By the sixtieth file, the raw text of every log is still being sent, although the sightings were extracted long ago.

Tool result clearing, part of the context editing beta on the Claude API, was designed for tool-heavy agentic workflows like this one. Older results such as file contents or search results are no longer needed once Claude has processed them. With the `clear_tool_uses_20250919` strategy, the API waits until conversation context grows beyond the configured threshold and then clears the oldest tool results in chronological order, so the earliest logs go first.

In the Python SDK, these arguments to `client.beta.messages.create` enable it with default options:

```python
betas=["context-management-2025-06-27"],
context_management={"edits": [{"type": "clear_tool_uses_20250919"}]},
```

Clearing invalidates cached prompt prefixes; `clear_at_least` sets a minimum number of tokens cleared each time.